**Our requests got much smaller after moving to Claude message threads, yet nothing is being cached. Is that a bug?**

Probably not, because sending less and caching are separate things. A message thread (Messages API beta, header `message-threads-2026-08-12`) lets later turns carry only new messages, but it doesn't enable prompt caching. Without the optional top-level `cache_control`, nothing is cached unless you add cache breakpoints yourself. To request caching on each turn with the Python SDK helper, set the field when creating it:

```python
thread = client.beta.messages.thread(
    model="claude-opus-5-6",
    max_tokens=1024,
    cache_control={"type": "ephemeral"},
)
```

Even then, caching begins only once the full conversation, counted together with `system` and `tools`, reaches the minimum cacheable length.